**Our scanner spits out TIFFs and the design team exports WebP. Do I have to turn everything into JPEG for Claude?**

Only the TIFFs need converting, and JPEG isn't the sole target. The Claude Messages API supports four image media types:

- `image/jpeg`
- `image/png`
- `image/gif`
- `image/webp`

WebP is on that list, so the design team's exports can go in as they are. TIFF isn't, so convert the scans to one of the four formats before you send them. When you use the `base64` source type, which embeds the encoded image in the request, name the format in `media_type`. Here `image_data` holds the base64 string of a WebP file:

```python
{"type": "image", "source": {"type": "base64", "media_type": "image/webp", "data": image_data}}
```